When operation actuals pulled for a quote agree within 1%, the whole group gets the label `probable_standard`, and not only the record that matches the routing. That rule belongs to the backflush check in Anthropic's Claude for Manufacturing plugin. It is applied while cost history, comparables, routings and operation actuals are gathered from the ERP by way of the `data-consolidate` skill. In the plugin's end-to-end quoting chain for requests for quote, the `rfq-to-quote` skill, this gathering and checking make up step 6.